`r.Message` is Claude's response on an `anthropic.MessageBatchSucceededResult`, the Go SDK type for a Message Batches API request that succeeded. The text is not a single field on the message. It sits in content blocks, so the code ranges over `r.Message.Content`, asserts each block to `anthropic.TextBlock` and reads `text.Text`.

```go
if r, ok := result.Result.AsAny().(anthropic.MessageBatchSucceededResult); ok {
    for _, block := range r.Message.Content {
        if text, ok := block.AsAny().(anthropic.TextBlock); ok {
            fmt.Printf("[%s] %s\n", result.CustomID, text.Text)
        }
    }
}
```